# How to extend a blocking script to a skill's injected commands in Claude Code

An injected command is a shell command that a skill runs while it loads. `PreToolUse` hooks never see injected commands, so a script that blocks destructive commands on `PreToolUse` leaves them uncovered until it is also attached to `PreSkillShellCommand`. These steps assume Claude Code v2.1.332 or later, macOS or Linux, and the sample blocking script `block-rm.sh` already saved in `.claude/hooks/`.

**1. Register the script.** Add this entry, which uses exec form, to `.claude/settings.json`:

```json
{
  "hooks": {
    "PreSkillShellCommand": [
      {
        "matcher": "Bash|PowerShell",
        "hooks": [
          { "type": "command", "command": "${CLAUDE_PROJECT_DIR}/.claude/hooks/block-rm.sh", "args": [], "onFailure": "block" }
        ]
      }
    ]
  }
}
```

Two tools run injected commands, and `Bash|PowerShell` matches both. With `onFailure` set to `"block"`, a hook that fails or times out prevents the command from running. Windows needs its own values for `command` and `args`.

**2. Create a harmless test skill.** Make the file `.claude/skills/hook-test/SKILL.md` and give it one line:

```
!`echo 'rm -rf'`
```

The command only prints text. It is read-only, deletes nothing and needs no approval.

**3. Trigger it.** Open a session in the terminal and type `/hook-test`.

**4. Read the result.** A working hook produces this message:

```
Not run in /hook-test: echo 'rm -rf' (blocked by hook: Destructive command blocked by hook)
```

Leave the script registered on `PreToolUse` too, since the two events cover different commands.